A logistics firm's shipment-tracking agent has been live for two months. Its engineer, Priya, notices that it now fails on kinds of cases that her original tests never included, and she wonders where new tests should come from.

Anthropic's Notes from the Field article "Don't let infrastructure slow down your agent build" (Alexander Bricken, December 14, 2026) points her to live traffic. It recommends sampling the agent's production runs and turning new failures into test cases, because this supplies new samples to grow the test set.

In practice, Priya pulls a sample of real runs, finds the ones that went wrong in new ways, and writes each up as a test case. Her evaluation harness, the tool that runs test cases against the agent and scores the results, then covers those failures whenever she changes the model, the prompt or a tool.